**Matching a plugin's reach to a scope**

How widely a Claude Code plugin should be enabled points to the scope to install it at. If you want it for yourself across all projects on your computer, that is user scope. When the whole team working in a repository should have it enabled, project scope is the fit. For a plugin that only you use, and only in one repository, choose local scope. These three options are Claude Code's install scopes.